**Is the Claude Tag API generally available yet?**

*A coworker told me it went GA for all organizations, so I assumed I could drop the beta header from my script that manages a Bundle's domains. True?*

No, keep the header. The Claude Tag API is in beta, and its beta header value is `experimental-claude-tag-2026-10-21`. Access is also narrower than your coworker described: only Claude Enterprise organizations can use it.

For the domain endpoints, which add, list, read, update and delete the entries that allow or block requests for a Bundle, each call has to carry two things. One is an Enterprise Admin API key, and the other is the set of Claude Tag API headers. Confirm that your organization is on Claude Enterprise and that the key in your script is that kind of key.